**Where replies to a Claude Code subagent's cross-session message arrive**

A subagent that messages another Claude Code session does not receive the reply itself; any response is delivered to the parent session's conversation. On August 27, 2026, release 2.1.248 began stating this routing explicitly. The note was placed in the result that the subagent got back from the `SendMessage` tool.